An airline dispatcher trades options in his Public account and needs more than a share price when he studies a position. He cares about which contracts exist, when they expire and how sensitive they are. Public Holdings, the Claude marketplace connector that brings a Public portfolio into Claude, has four tools named for options. They are `get_option_chain`, `get_option_expirations`, `get_option_greek` and `get_option_greeks`. An option chain is the set of contracts available on an asset, and greeks are measures of an option's price sensitivity. The greek tool appears in both a singular and a plural form, as two separate entries. The connector also has a tool called `get_strategy_quote`. Options are one of the four asset classes it covers, alongside equities, bonds and crypto.